**Code review: Entra ID credentials for a model gateway**

The pull request moves a self-hosted Claude Managed Agents server to a model gateway that verifies Microsoft Entra ID tokens against its own app registration. It swaps in this `credentials` block:

```yaml
inference:
  credentials:
    supplier: azure
    azure: { scope: "api://11111111-2222-3333-4444-555555555555/.default" }
```

**Comment on `scope`.** The format is right: an application ID URI followed by `/.default`, and the plain application ID with the same suffix would also be valid. Please confirm that this ID belongs to the gateway's registration and nothing else. The server hands this token to the gateway, so a token scoped to a different resource would let whoever operates the gateway act as our server on that resource.

**Comment on rollout order.** The plan starts the servers first and assigns the required app role afterward. Reverse those steps. The token is issued to the server's own Azure identity, configured as it is for Entra ID under Microsoft Foundry, and a role granted after startup has no effect until the server next gets a token.

**Comment on caller identity.** These tokens name that Azure identity only. If the gateway ever has to know which person is behind a call, this supplier can't provide it, and we would switch to `oauth_exchange`.

**Comment on testing.** The test turn was run under a developer's identity. Repeat it through the gateway under the identity that the servers will actually use before we rely on `azure`.

**Comment on the staging server.** Staging keeps the default provider and reaches a gateway through `ANTHROPIC_BASE_URL`, and every turn there reportedly fails. A gateway named that way can reject the server-side fallback field or header. If that proves to be the reason, set `inference.model_fallback` to `false` in staging's settings file.